**I typed an agent's `model` field as a string in my client, and it doesn't match the `GET /v1/agents` output. What shape is it?**

In the example response of List Agents, an endpoint of the Claude API's Managed Agents beta, `model` is an object, and the model name sits inside it under `id`:

```json
"model": {
  "id": "claude-opus-5-5",
  "effort": {
    "type": "low"
  },
  "inference_geo": "inference_geo",
  "speed": "standard"
}
```

To get the model name from that structure, read `model.id`, which is `claude-opus-5-5` here. Watch `effort` as well, because it is a nested object with a `type` field (`"low"` in this example). The `inference_geo` and `speed` values shown are plain strings.